A **Test users** address on a Sign in with Claude app (beta) is compared with the email address of the person's Claude account. The comparison ignores letter case and is exact in every other respect. A `+` suffix therefore makes a different address: with `name@example.com` on the list, an account registered as `name+test@example.com` can't sign in while the app is in testing.